"Summarize the transcript inside <summary></summary> tags." is the first sentence of the prompt recommended for applications that compact Claude Fable 5.1 conversations in their own code. The sentence after it sets the goal:

```text
Include relevant information in the summary such that this conversation will be continued by a new context window without needing to redo work or be reprovided with relevant constraints or context.
```

The summary therefore serves as a handoff: the next context window picks up from it without repeating finished work and without being told the constraints again.